**Our organization has ZDR turned on. Can we use Claude Tag?**

No. Claude Tag isn't available to organizations with Zero Data Retention (ZDR) enabled. The reason is that Claude Tag retains two kinds of data: channel memory and session transcripts. You may have seen that its sessions run in ephemeral sandboxes, one per Slack thread, that are released when the thread goes quiet. That release removes files that existed only inside the sandbox, but it doesn't mean nothing is kept. Channel memory and transcripts are still retained, and that retention is what makes Claude Tag unavailable while ZDR is enabled for your organization.